Before approving a deployment, a brewery's IT lead asks which container can see the entire folder of keys and tokens, and what command it runs. The deployment is a Claude Enterprise MCP tunnel on Docker Compose that connects a batch-tracking server to claude.ai.

The answer is the `setup` service, the only one that mounts all of `./data`. It can create the certificate authority (CA) and the proxy's server certificate, and add the CA with an Owner's setup token through the tunnel certificate API, which is in beta. It runs `init`:

```yaml
    entrypoint: ["/setup"]
    command:
      - init
      - --api-url=https://api.anthropic.com
      - --output=dir:/data
      - --transport=relay
      - --tunnel-id=${TUNNEL_ID:?}
      - --tunnel-domain=${TUNNEL_DOMAIN:?}
      - --skip-token
      - --register-ca
    volumes:
      - ./data:/data
```

The tunnel ID and domain come from `.env`. The other two services, `mcp-proxy` and `tunnel-client`, mount individual files only.